**Is server-side fallback generally available, and which Claude models can use it?**

*I want the API to retry on another model when Claude refuses a request. Can I turn that on for my model today?*

Server-side fallback, where the API hands a refused request to another model, is in beta. You enable it with the beta header `server-side-fallback-2026-07-01`. Two platforms offer the beta: the Claude API and Claude Models on Google Cloud (Anthropic managed).

These ten models support it:

- `claude-fable-5-2`
- `claude-mythos-5-2`
- `claude-fable-5-1`
- `claude-mythos-5-1`
- `claude-fable-5`
- `claude-opus-5-6`
- `claude-opus-5-5`
- `claude-opus-5`
- `claude-sonnet-5-6`
- `claude-sonnet-5-5`

Check your model ID against that list exactly. Version suffixes matter: `claude-sonnet-5-5` and `claude-sonnet-5-6` are the two Sonnet entries.